**I replied to an async build call with `"status": "running"` and the content "Compiled OK, 0 errors", since that stage had passed. Claude moved on as if the whole build was done. Why?**

That content reads like a final outcome, which can lead Claude to treat the call as finished. With async tools on the Claude API, the first running result should be short and should say that the work is still running:

```json
{
  "type": "tool_result",
  "tool_use_id": "toolu_01",
  "content": "Started job 31. The build is still running.",
  "status": "running"
}
```

Send the build's output in late results, which are later `tool_result` blocks carrying the same `tool_use_id`. Also keep text from sources outside your control out of that first result.